At the start of each session, a tabletop game-master bot has no earlier Claude reply to point to. Its Go developer wants help tracking how the cached rulebook prompt behaves from turn to turn, so on the opening request they pass an empty struct and assume the feature is now on.

The feature is cache diagnostics, and the empty struct is the mistake. In the Claude Go SDK, the `Diagnostics` field has to be sent on every turn, but `anthropic.DiagnosticsParam{}` sends nothing at all. The first turn needs an explicit null for the previous message ID:

```go
import "github.com/anthropics/anthropic-sdk-go/v2/packages/param"

// first turn
Diagnostics: anthropic.DiagnosticsParam{PreviousMessageID: param.Null[string]()},
```

`param.Null[string]()` comes from the SDK's `packages/param` package, which needs its own import. From the second turn onward, `PreviousMessageID` carries the prior response's ID as `anthropic.String(previous.ID)`.